An author whose bug has already been fixed pushes back on a reviewer: why add still more test work when the problem is gone? REVIEW.md in the anthropics/terraform-provider-anthropic repository gives the reason in one sentence: "A break that review finds and the tooling never learns is one a user finds next time." The rule behind it applies to breaks that CI's `breaking-changes` job missed. The reviewer asks for a check in `tools/tfcompat`, the tool behind that job, with a row in its mutation table. Where the break happens while talking to the API and the job cannot see the class at all, the reviewer asks for a provider test instead. REVIEW.md also notes who bears the cost of a missed break: people apply configurations and state they wrote months ago, unattended, gated on `terraform plan -detailed-exitcode`.